The gotchas file of the canva-creator skill, in Anthropic's Small Business plugin, states that HubSpot rejects social posts whose `scheduledAt` value, the scheduled time of the post, is in the past. The rejection is a validation error. It can happen when the content calendar was built on an earlier date and the owner is only now staging the posts, so some dates may have passed. In the file's example, a calendar is built on April 1st, the owner approves it on May 15th, and staging without a check returns 400 for the post dated "April 30th 10:00 AM".